On-demand compaction cannot be used without its beta header, `compact-2026-09-04`. The feature is a Messages API beta on select Claude models in which the application asks for a conversation summary by adding this parameter to a request:

```json
"compaction": {"type": "summarize"}
```

The header goes on that request and on every later request that carries the signed `compaction` block returned by Claude. On Amazon Bedrock (bedrock-runtime), where the feature is available through the InvokeModel API, the beta is sent in the request body.